A `rank` of 0 on a deactivated Claude Code managed-settings assignment means the deleted group stood first in the ranked list of assignments. The value is optional and can be null. Next to it, the Claude Compliance API record identifies the deleted group in `group_id` and the profile formerly assigned to that group in `profile_id`. These fields belong to `org_claude_code_managed_settings_assignment_deactivated`, shown here in part:

```json
{
  "type": "org_claude_code_managed_settings_assignment_deactivated",
  "group_id": "rbac_group_...",
  "profile_id": "cmsp_...",
  "rank": 0
}
```